**Our cloud admin is drafting the trust relationship for my Claude agent's role and asked me for the exact principal string. What do I send her?**

Send her the service principal `aws-external-anthropic.amazonaws.com`, together with the two actions that it must be allowed to call: `sts:AssumeRole` and `sts:SetSourceIdentity`. Both belong in the trust policy.

This applies to Managed Agents scheduled deployments (beta) on Claude Platform on AWS, where every scheduled run creates its session as an IAM role in your AWS account. The role in question is the one that you name in the agent's `execution_identity` field when you create the agent. Let her know that the role's own permissions are a separate item: they need to allow `aws-external-anthropic:CreateSession`, `sts:GetWebIdentityToken` and `sts:TagGetWebIdentityToken`.